The analysis tool is a feature of Claude.ai through which Claude can write JavaScript code and run it directly in Claude.ai. Anthropic presented it in the post "Introducing the analysis tool in Claude.ai." According to Anthropic, this ability to write and execute code enables precise data analysis and real-time insights, with results that are mathematically accurate.